`wrap-up` is a Claude Code skill, at version 0.2.0, in the GitHub repository anthropics/launch-your-agent. It closes out, or later revisits, a founder's build on Claude Managed Agents. A run of the skill refreshes the build's overview page, recaps every primitive (a building block such as a Session or Deployment) that the founder now owns, and shows the run log and live status. It also suggests 1–2 next upgrades tailored to the agent and sweeps hygiene: sessions archived, the key only in `.env`, and no literal dates in deployment kickoffs.